**`include_inherited` on the Claude Tag list endpoints**

`include_inherited=true` changes what `settings` means in the responses of two beta Claude Tag API endpoints, List Slack Channels and List Slack Workspaces:

```
GET /v1/organizations/claude_tag/slack_channels
GET /v1/organizations/claude_tag/slack_workspaces
```

With it, each listed channel or workspace carries the settings that actually apply there. If a settings level, one of the places a value can be stored and inherited from, could not be read, the request fails with 503 instead of resolving against it. A `page` cursor only resumes a request that uses the same `include_inherited` value.